The `trade-study-report` skill in Claude for Manufacturing covers near-ties and mixed scales among its edge cases. When two design options are within noise of each other, it says so explicitly rather than presenting a false winner. When scores sit on inconsistent scales, such as 1–5 against 1–10 against raw units, it normalizes them and shows the normalization it applied.